`gcloud auth login` and `gcloud auth application-default login` are both run before Terraform touches `customer-bucket-setup-gcs.tf`, the setup file for a Google Cloud bucket in Enterprise Frontier Safeguards (beta) customer-owned storage. After signing in, turn on three services with `gcloud services enable`, passing your project ID to `--project`:

```bash
gcloud auth login
gcloud auth application-default login
gcloud services enable storage.googleapis.com --project acme-claude-storage
gcloud services enable cloudkms.googleapis.com --project acme-claude-storage
gcloud services enable iam.googleapis.com --project acme-claude-storage
```

Replace `acme-claude-storage` with your own project's ID.